ClassDojo is a small education company based in North America that uses Claude, Anthropic's AI model, through the Claude Platform. It builds Claude into AI teaching assistants meant to help teachers focus on teaching children. Anthropic's customer case study, titled "ClassDojo saves teachers time with Claude", puts the company's reach at 45 million kids, families and teachers in 180 countries.